A federation rule can cover a whole Anthropic organization, extending even to workspaces that did not exist when the rule was made. Such a rule disregards its `workspace_ids` list during token exchange, so a non-empty list on it does not restrict where it is enabled. To recognize these organization-wide rules in Terraform, check whether `applies_to_all_workspaces` is true on the item returned by the Anthropic Terraform provider's `anthropic_federation_rules` data source.